**Does tool search use a special method in the Anthropic Python SDK, or the normal messages call?**

It uses the normal `client.messages.create` call. The tool search tool is one more entry in `tools`, with only a `type` and a `name`. Your own tools keep their usual `name`, `description`, and `input_schema`, and each one to be loaded on demand adds `"defer_loading": True`.

```python
import anthropic

client = anthropic.Anthropic()

response = client.messages.create(
    model="claude-opus-5-6",
    max_tokens=2048,
    messages=[{"role": "user", "content": "Find files about invoices."}],
    tools=[
        {"type": "tool_search_tool_regex_20251119", "name": "tool_search_tool_regex"},
        {
            "name": "search_files",
            "description": "Search through files in the workspace",
            "input_schema": {
                "type": "object",
                "properties": {"query": {"type": "string"}},
                "required": ["query"],
            },
            "defer_loading": True,
        },
    ],
)

print(response)
```

The search tool entry itself stays non-deferred, since at least one tool must load up front.